**testdino-health: when to ask the user**

The `testdino-health` skill in the TestDino plugin (GitHub repository anthropics/claude-plugins-community) limits when Claude should ask the user to pick a target. TestDino's `health` tool confirms which organizations and projects the user can access. After that call, the skill says to "ask the user which organization or project they want only if the correct target is still ambiguous." If the correct organization and project are already clear, Claude is not meant to ask.